Getting payment-processor data without a working connector means downloading it by hand. Activity → Download → CSV is the PayPal route and produces the transaction history, while Dashboard → Payouts → Export is the Stripe route and produces the payout report. Both routes are listed in the CSV fallback that Claude follows in the tax-season-organizer skill of Anthropic's small-business plugin, which applies when a connector is unavailable and the user has to supply exports.